**Who rejected the retry: the token check or the model?**

The status code alone can't say why a retry after a Claude refusal failed, because the fallback model's own validation returns a 400 and token problems normally return a 400 `invalid_request_error` too (a documented exception may use another status). The start of the message settles it. Without the marker, the fallback model's validation rejected the request. With it, the fallback credit beta (`fallback-credit-2026-07-01`) is reporting a token error, and that marker is `fallback_credit_token:`.